Setup for dynamic workflows in Claude Managed Agents has a configuration part and a prompt part. The configuration part is the `workflows` entry in the agent's `multiagent` object:

```
multiagent: {type: "multiagent_20261001", workflows: {type: "enabled"}}
```

The prompt part is a line in the agent's system prompt that says when to start a workflow run, which is the background job where the agent runs many agents in phases. A developer supplies both parts.